Tomas manages a third-party (3P) deployment of Claude Desktop for a marketing agency. He enabled history import with `claudeAiImport.enabled` set to `true`, which lets people bring earlier sessions into the app, but few colleagues found it under Settings > Import. He was about to send reminder emails, though new hires have nothing to import.

The setting `claudeAiImport.bannerBehavior`, added in Claude Desktop v1.28929.0 (2026-08-11), controls an optional banner on new tasks that offers the import. It takes three values:

- `off`, the default, shows no banner.
- `detect` shows it only when earlier sessions are found on the computer.
- `show` shows it to everyone, until they dismiss it or import.

For Tomas, `detect` fits best, because it reaches people whose computers hold earlier sessions and leaves the others alone.